**I use "Allow with review" in Slack, so if Claude creates a ticket and I don't like the result, it gets rolled back, doesn't it?**

It doesn't. In Claude Tag, review controls what posts to the channel from a personal connector task; actions Claude has already taken, like creating that ticket, stay done. If you want Claude to stop and ask ahead of each use of a tool, an Owner has to set the tool to **Always ask** in **Organization settings > Connectors** at `claude.ai/admin-settings/connectors`. Keep the reach in mind: this setting isn't limited to Slack and applies anywhere members use that connector in Claude. Setting **Always ask** yourself has a different effect, since Claude then doesn't use the tool in a channel thread at all.